The fictional card-declines triage reference in Anthropic's anthropics/oncall-kit repository names three symptoms of a card-decline incident at its made-up web shop. The first is a decline rate above baseline on the "Payments SLO" dashboard. The second is a set of support reports saying "card doesn't work" that cluster in time. The third is a dip in checkout conversion while traffic stays flat.